Chat and Cowork unified, the new unified Claude experience on Enterprise plans, treats local access as optional. Members who want it can link their computers through the Claude desktop app, which lets Claude work with local folders, local MCP servers, and applications. The organization's Computer access and device policies govern this access.